A team whose Claude Managed Agents (beta) sessions attach a `github_repository` or a `file` resource should check the environment type before moving those sessions. One type rejects both resources: the self-hosted environment, whose `config` is `{"type": "self_hosted"}`. Sessions there take only `memory_store` resources, and those attach at session creation rather than through `client.beta.sessions.resources.add`, the Python and TypeScript method for adding resources later.